New users of Arjun's note-taking tool approve access in their web browser and then sit on a page there. His server has its access token, but the tool never appears in Zoom.

A step is missing. In the initial install of a Zoom App, the Web OAuth token exchange is followed by deep linking, according to the architecture reference in the partner-built Zoom plugin in Anthropic's knowledge-work-plugins repository. A deeplink is the URL that opens the app in Zoom, and the backend must get one. It requests the link from Zoom's `/v2/zoomapp/deeplink` endpoint with the access token and redirects the user to that URL. The Zoom client then opens and loads the frontend URL in its embedded browser. Once the frontend calls `zoomSdk.config({...})` from the `@zoom/appssdk` SDK, the app is ready.